**knowledge-synthesis skill: three summarization tiers**

In Anthropic's enterprise-search plugin, part of the knowledge-work-plugins GitHub repository, the knowledge-synthesis skill combines search results from several company tools into one answer. It scales its summarization strategy to the number of results and defines three tiers: small result sets of 1-5 results, medium result sets of 5-15 results, and large result sets of 15+ results. Each tier has its own answer template for Claude to follow.